**Q: As messages stream in, how can I tell which ones come from a subagent and which from the main agent?**

Look at the `parent_tool_use_id` field. In the Claude Agent SDK, messages that originate within a subagent's context include it, so a value there means that the message comes from inside a subagent's execution. In Python, within your `query()` loop, check that the attribute exists and has a value:

```python
if hasattr(message, "parent_tool_use_id") and message.parent_tool_use_id:
    print("  (running inside subagent)")
```

The TypeScript SDK uses the same field name:

```typescript
const msg = message as any;
if (msg.parent_tool_use_id) {
  console.log("  (running inside subagent)");
}
```